Halfway through planning a renewal campaign, the product manager of a language-learning app realizes she needs three things: current numbers, a new grouping of customers, and a custom figure her team has not defined yet. She would like to handle all three in the chat where she is drafting the plan.

Her company uses Adobe Customer Journey Analytics, which has a plugin in the Claude marketplace. According to its listing, the plugin lets users pull metric data, create and manage segments and calculated metrics, and get instant answers directly in the Claude conversation. Those capabilities line up with her needs: metric data for the numbers, a segment for the customer grouping, and a calculated metric for the custom figure.

She adds it with the "Add to Claude" link at claude.com/marketplace/plugins/adobe-cja. Its tool list includes `run_Report`, `upsert_Segment` and `upsert_CalculatedMetric`.